**Removing a Message Batch**

To remove a Message Batch, which is a batch of Message creation requests, the Claude API's beta Message Batches API offers a dedicated operation separate from cancellation. The caller sends an HTTP DELETE request to the batch's own path, filling in that batch's ID. The operation is titled "Delete a Message Batch" and looks like this:

```
DELETE /v1/messages/batches/{message_batch_id}
```